Noor maintains an in-house plugin that supplies two subagents to her company's Claude Code users. Looking for its runs in the telemetry backend, she finds no trace of the plugin's name, only rows marked "third-party".

In Claude Code's OpenTelemetry event `claude_code.subagent_completed`, the attributes `plugin_id_hash` and `plugin.name` are present for plugin-provided agents. Names of official-marketplace plugins appear verbatim in `plugin.name`. Other plugin names, including Noor's, are replaced with `"third-party"` unless `OTEL_LOG_TOOL_DETAILS=1` is set:

```bash
export OTEL_LOG_TOOL_DETAILS=1
```

With that variable in the environment of sessions that export telemetry, she can filter `plugin.name` on her plugin's actual name. The same setting stops her agents' names from being replaced with `"custom"` in `agent_type`. Her queries should expect the two plugin attributes only on events from agents that a plugin provided.